**What exactly does the session tool runner in the Anthropic Go SDK take off my plate, and what's still my job?**

For a Claude Managed Agents session, the runner (created with `client.Beta.Sessions.Events.NewToolRunner`) does three things: it runs allowed custom tool calls, sends their results back to the session, and reconnects. Two things it leaves alone. It sends no tool confirmations, so calls paused on `ask` need your allow or deny, and it doesn't show you the agent's messages. That makes it a companion to your own event loop, never a replacement: run both side by side, with your loop streaming events, displaying output and answering confirmations. Use the latest SDK, because an older runner can run a denied call.